**How often do I run the federation command for Claude Platform on AWS?**

*Someone pasted an AWS CLI command in chat that cleared our errors. Should it go in the startup script of every service?*

It doesn't need to. The command is run once for each AWS account:

```bash
aws iam enable-outbound-web-identity-federation
```

It addresses one specific symptom, where every request to Claude Platform on AWS comes back with this message:

```text
Outbound web identity federation is disabled for your account
```

Because the step is per account, running it in one account does nothing for another. If a staging account shows the same message after production was fixed, run the command for the staging account as well.